**Upgrade checklist for Claude Code 2.1.329**

Some changes in Claude Code 2.1.329 call for a check after updating. Each item begins with the condition under which it applies.

**If earlier versions saved scheduled tasks:** schedule them again where they are wanted, because most of them need it in new signed-in sessions. Running `--resume` on a task's own session still runs it. Choosing 'Exit and stop tasks' ends the session's scheduled tasks so that a resume does not run them again, unless the exit happens while Claude is responding.

**If a self-hosted runner uses `--repository-folder`:** compare the folder with the runner's capacity. The flag names the folder that sessions use for a repository, and at `--capacity 1` it takes most folders in the base folder. Above capacity 1, a folder in that location stops start-up. Check for overlap too, since another repository's session that overlaps one is refused.

**If a gateway runs with `access_control.allow_cidrs` empty:** expect a notice at every start in place of the former start-up warning. Text logs show it in a box, and it says never to expose the gateway to the public internet.

**If work depends on computer use on macOS:** test it again. The feature moved to newer safety rules, under which some actions are refused and some apps have less access. It also gives up on an app launch that has not finished after 30 seconds.